**Q: When should I reach for policy-diff in the regulatory-legal plugin, and what do I pass it?**

Use the policy-diff skill from Anthropic's claude-for-legal repository when a regulation has changed and you need to know which of your policies it touches and what the gap is. Its description lists trigger phrases such as "diff this reg against our policies", "which policy does this affect" and "gap analysis". It is also meant to run when another skill in the plugin, reg-feed-watcher, hands off a material item. The argument is either the name of the regulation or pasted regulation text or a summary, as its hint shows:

```
argument-hint: "[reg name, or paste reg text/summary]"
```